Marcus manages the product for a help-desk platform. Most customers share one server, but a few large accounts want broader permissions or run on their own server address. He assumes he will need a separate Claude listing for every such customer.

One listing in Anthropic's connector directory can cover them all, in either of two ways. He can list the MCP server with safe, broadly applicable defaults and hand large accounts a separate URL to add as a custom connector with elevated permissions or tenant-specific configuration; Claude can then mark that connector's open MCP Apps **Unverified**. Or, if every customer's address differs, as in `{tenant}.mcp.example.com`, he submits one listing with a URL pattern and each user enters their own URL on connecting. That second option requires the **Verified** label before publication, limits his authentication options, and means Claude won't transfer files for the listing.